Logging an ID for every Claude API response takes two code paths, one for success and one for error responses. On the success path the ID comes from the response. In the Anthropic Python SDK that looks like:

```python
client = anthropic.Anthropic()

message = client.messages.create(
    model="claude-sonnet-5",
    max_tokens=1024,
    messages=[{"role": "user", "content": "Summarize this ticket."}],
)
print(message._request_id)
```

On the error path the ID comes from the SDK error, where Python names it `request_id`, with no leading underscore.